On ambiguity, the "Delivering work" system prompt block asks Claude Fable 5.1 to read a request "the way a careful colleague would": routine judgment calls are its own, and a check-in is warranted only when different readings would lead to materially different work. For a question arising mid-task, the model first completes whatever doesn't depend on the answer. It then states the assumption it made. If a wrong guess would be unsafe or make the work useless, it instead asks at the end of a turn that also delivers the progress.